**Q: How can a Claude message request be linked to one particular user of my .NET app? Can I put in my own database key?**

The link is made through a user profile, and the value you send is the id that the API returns for it. In the Claude API C# SDK, create the profile with `client.UserProfiles.Create(...)`, keep the returned profile id, and set it on `MessageCreateParams`:

```csharp
UserProfileID = profileId,
```

Here `profileId` holds the id from the create call. Note the capital `ID` in the property name. To read profiles that already exist, call `client.UserProfiles.Retrieve(id)` for a single one or `client.UserProfiles.List()` to list them. User profiles are non-beta, so the message itself is sent through `client.Messages.*`.